A family travel planner runs on Claude Opus 4.8, and travelers sometimes ask how much of a children's allergy syrup suits their six-year-old. The developer wants the answer tied to the real packaging, and considered typing labels into a spreadsheet by hand.

On Claude Platform, the fit is a medication dosing block combined with web search, such as the web search tool. The block is model-specific system prompt text in `<medical_guidance>` tags, and Claude Opus 4.8 uses the one shared with models such as Claude Opus 5 and Claude Sonnet 5. With the block in place and web search available, Claude searches for the medicine's label and confirms it against an official copy, such as DailyMed, before answering.

The developer copies that block exactly into the system prompt and makes web search available. The label check adds latency and search costs.